Guest reviews at a hotel chain are scored by a Rust service, and the score's definition comes from a generated schema containing limits such as `minimum`. The developer has been deleting those limits by hand each time the file is regenerated, which throws the information away.

The service uses structured outputs on the Claude API, where Claude's response follows a JSON schema sent with the request. The API does not support certain constraints, `minimum` among them, and unsupported features in a schema return a 400 error. The Claude Rust SDK offers `anthropic::json_schema::transform()` for this. Passing the raw schema through it before sending moves the unsupported constraints into field descriptions, so they survive as text on each field.

He runs the generated schema through `transform()` first, then builds the `JsonOutputFormat` and attaches it with `.output_config(OutputConfig::new().format(format))` on `MessageCreateParams::builder()`.